Before adding prompt cache troubleshooting to a newsroom fact-checking tool, its developer opens the config file and finds both older and newer Claude model IDs. Each one has to be checked against what the API can explain.

Cache diagnostics, which compares consecutive requests and reports where the prompt prefix diverged, is stable on the Claude API and on Claude Models on Google Cloud (Anthropic managed). It supports these models:

- Opus: `claude-opus-5-6`, `claude-opus-5-5`, `claude-opus-5`, `claude-opus-4-8`, `claude-opus-4-7`, `claude-opus-4-6`, `claude-opus-4-5-20251101`
- Sonnet: `claude-sonnet-5-6`, `claude-sonnet-5-5`, `claude-sonnet-5`, `claude-sonnet-4-6`
- Haiku: `claude-haiku-5-5`, `claude-haiku-4-5-20251001`
- Fable: `claude-fable-5-2`, `claude-fable-5-1`, `claude-fable-5`
- Mythos: `claude-mythos-5-2`, `claude-mythos-5-1`, `claude-mythos-5`, `claude-mythos-preview`

For every configured model on this list, the developer includes the `diagnostics` object on each request and passes the previous response's `id` as `previous_message_id`.